Saving only the text of each reply as chat history leaves out the reasoning that Claude did in a Claude Messages API conversation. For Claude to keep that reasoning, the history needs the complete response, with nothing edited and nothing filtered out, including blocks that have no visible text. A request that returns tool results cannot do without them. The parts to preserve are the thinking blocks, and they travel in `messages` with the rest of the response, as in this Python line, where `first` is the earlier response:

```python
messages.append({"role": "assistant", "content": first.content})
```